Some changes in Security posture are not recorded by the Compliance API Activity Feed, and recorded activities can be delayed. A gap in your SIEM (security information and event management) data could have either cause, which makes the gap unsafe to alert on. To find out whether your records agree with current Security posture results, run a separate comparison of the two. For detection rules themselves, the trigger should always be a stored activity and never a missing one.